**A senior analyst on my team built one spreadsheet model by hand that everyone agrees is right. We want Claude Managed Agents to produce more like it, but nobody has written down what makes it good. Where do we start?**

Start from that spreadsheet. An outcome in Managed Agents (beta) requires a rubric: Markdown with explicit, independently gradeable criteria that a separate grader scores the agent's work against. When you have no rubric but do have a known-good artifact, have Claude analyze the artifact, then turn the analysis into the rubric.

Keep the resulting criteria concrete, because the grader scores each one separately. Send the rubric in `user.define_outcome` as `{"type": "text", "content": ...}`, or upload it once with `client.files.upload(...)` and reference it as `{"type": "file", "file_id": ...}` across sessions.